After `retries_exhausted`, the idle stop reason for a turn that failed on an error, a Claude Managed Agents (beta) session with workflow runs (executions of agent-written multi-agent programs) takes one of two paths. If a run ended and the agent has not yet read its result, the server begins a new turn without input from you. The session returns to `running`, and you wait for the next idle. If the session remains idle, read the preceding `session.error` and fix the cause. Then either send a `user.message` or read each run's `result` yourself.